**Writing my first system prompt and I'd love a real-world example. Does Anthropic show the one Claude Fable 5.1 runs with in its own chat products?**

It does. The system prompt, meaning the standing instructions the model is given, that Claude Fable 5.1 uses on claude.ai and in the Claude apps is published in the release notes area of the Claude Platform docs:

https://platform.claude.com/docs/en/release-notes/system-prompts/claude-fable-5-1

Keep its scope in mind as you read: it's the prompt for Claude Fable 5.1 on claude.ai and the Claude apps. If you also want advice on writing your own prompts, the separate "Prompting Claude Fable 5.1" guide offers model-specific guidance for long-horizon and agentic work. Note too that Claude Fable 5.1 is a legacy model, and Claude Fable 5.2 is the current Fable model.